An office manager at an architecture firm, Kwame, is writing a short staff note about speaking prompts into the Claude phone app. He has read that the audio is deleted after transcription, the chat text is retained according to Anthropic's retention periods, and voices are not used for model training. Some colleagues use personal Claude Pro accounts, and the firm also has Claude for Work.

Those statements describe dictation on the Claude mobile apps, which converts spoken prompts to text, and they apply to Anthropic's consumer products: Claude Free, Pro and Max, including when accounts from those plans use Claude Code. They therefore cover the colleagues on personal Pro accounts. For those accounts, transcribed text may be used under their privacy settings if they allowed chats to improve Claude. Claude for Work and the Anthropic API are commercial products with separate documentation, which Kwame should consult for the firm's accounts.